**One service, two jobs: model calls plus full use of Claude Managed Agents, on Claude Platform on AWS. Which managed policy?**

Use `AnthropicLimitedAccess`. It starts with every action in `AnthropicInferenceAccess`, the managed policy for synchronous and batch inference, and adds all Claude Managed Agents actions. Those cover agents, sessions, environments, vaults, memory stores, webhooks, and self-hosted environment work.

The policy also includes `AssumeConsole`, the action required to open the Claude Console, but allows it only under a condition. `AnthropicInferenceAccess` alone would fall short for your service, because it grants no Managed Agents write action such as create, update, or archive.